**Anatomy of a `.jsonl` results line**

A `.jsonl` results file from the Claude Message Batches API holds one valid JSON object per line, each describing a single request. The object has the request's `custom_id` and a `result` with a `type`; a `succeeded` result also contains the full `message`. The API version of the request that created the batch determines the version the results use. This line comes from a `claude-opus-5-6` request:

```jsonl
{"custom_id":"my-first-request","result":{"type":"succeeded","message":{"id":"msg_01FqfsLoHwgeFbguDgpz48m7","type":"message","role":"assistant","model":"claude-opus-5-6","content":[{"type":"text","text":"Hello! How can I assist you today? Feel free to ask me any questions or let me know if there's anything you'd like to chat about."}],"stop_reason":"end_turn","stop_sequence":null,"usage":{"input_tokens":10,"output_tokens":34}}}}
```